**Questions from a member leaving a Claude Team or Enterprise organization**

*How do I get my account removed?*
If you aren't an Owner, contact one of your organization's Owners and ask them to have your account removed.

*Will my teammates keep the projects I shared?*
That depends on how you shared them. A project shared with the whole organization appears under the "Team" tab, and remaining members can view or edit it as their permissions allow. A project shared only with specific users appears for those users under "Shared with me." The new version of projects (beta) is different: those projects stay with your account, and other members can't open them.

*What becomes of the skills I uploaded?*
Removal doesn't delete skills uploaded to your own account. Those you never shared stay on the account and remain recoverable. Should you be added back with the same email address, look under Customize > Skills, where they reappear and can be downloaded.

*If I rejoin later, do I start from nothing?*
No. Being added back to the same organization under the same email address restores your previous chats, projects and skills.

*Can the organization still get my chats after I've gone?*
Yes, through its Primary Owner, who can export a removed member's project data and chats. Data retention settings may affect what that export holds, and data exports don't yet include the new version of projects (beta).